Before a dog-walking marketplace can store any walker's Slack login for its scheduling agent, it needs a container to put that login in. On Claude Managed Agents the container is a vault, which holds credentials for MCP servers, and the Anthropic Java SDK creates one through the beta client.

`client.beta().vaults().create(...)` accepts a single `VaultCreateParams`. Its builder takes a `displayName`, a readable label such as "Alice", and `metadata`, where the marketplace can note its own identifier for the walker.

```java
var vault = client.beta().vaults().create(VaultCreateParams.builder()
    .displayName("Alice")
    .metadata(VaultCreateParams.Metadata.builder()
        .putAdditionalProperty("external_user_id", JsonValue.from("usr_abc123"))
        .build())
    .build());
System.out.println(vault.id()); // "vlt_01ABC..."
```

What comes back is the vault object, and its `id()` has the form `vlt_01ABC...`. Later calls use that value: adding a credential, attaching the vault to a session, or archiving it.